Tomasz, the Slack workspace admin at a game studio, gets a forwarded screenshot from a producer: Claude refused to produce a linking code and said "This workspace's Claude app installation is out of date". He wants the exact steps to unblock Claude Tag setup.

He does three things:

1. Click the **reinstalls the Claude app** link in Claude's reply, or open Claude for Slack (`claude.com/claude-for-slack`) and click **Add to Slack**. He doesn't uninstall first, since this installs over the existing app and settings carry over.
2. Approve Slack's consent screen, which lists each permission being added. If **Unapproved permissions requested** appears instead of completing, that request needs approving.
3. Run `@Claude connect` again.

A successful reinstall shows in the last step: the reply contains a pairing code, the link code Claude previously couldn't create, in place of the error.